**What Claude Tag retains in a Slack channel**

Someone in a channel can tell Claude Tag to remember a fact, and Claude also writes notes of its own as it works there. These entries are stored separately for every channel and are called channel memory. A second kind of entry reaches further: Claude reads it in all channels of the workspace and can save it from a public channel. Those entries are workspace notes.